**Q: I downloaded an Artifact as a ZIP, got a 200, it opens fine, and several files I expected aren't in it. Shouldn't that have been an error?**

It's allowed behavior. When the Compliance API's Download Code Artifact Content endpoint (`GET /v1/compliance/apps/code/artifacts/{artifact_id}/content` with `multi_file_format=zip`) returns a ZIP archive of a version's files, the archive can leave out some of those files, even all of them, and the response is still a `200`.

Open the index, `files.json`, in the archive's top-level folder. Its `files` field lists what the archive holds, and `omitted_files` lists the version's files that were left out. One gap remains: an Artifact can also keep content outside the version's files, and neither field shows when that content is left out.